# Design note: a maintenance assistant built on the Claude API

**Context.** Field technicians will ask Claude about pumps and compressors, and each request includes the relevant service manual. The main risk is hallucination, meaning generated text that is factually incorrect or inconsistent with the context the model was given. Even the most advanced language models, Claude among them, sometimes produce such text, and it can undermine the reliability of a tool like this one.

**Decision 1: the manual is the only permitted material.** The prompt applies external knowledge restriction, an explicit instruction that Claude use information from the provided documents alone and set its general knowledge aside.

**Decision 2: an admission of uncertainty counts as an acceptable answer.** Explicitly permitting Claude to say that it doesn't know can drastically reduce false information. The prompt states the permission and supplies the exact sentence to use when Claude is unsure or the manual lacks the needed detail.

```text
Answer the technician's question using only information from this
manual. Do not use your general knowledge.

<manual>
{{MANUAL}}
</manual>

Question: {{QUESTION}}

If you're unsure about any aspect or if the manual lacks necessary
information, say "I don't have enough information to confidently
assess this."
```

**Remaining risk.** Both measures belong to a set of techniques that also covers quote grounding, citations, chain-of-thought verification, best-of-N verification and iterative refinement. These techniques cut hallucinations significantly, but they do not remove them completely. Critical information must always be validated, especially where the stakes are high, so a technician confirms any pressure limit or torque value against the manual before acting on it.